**`pause_after_compaction` must be `true` on a thread**

`pause_after_compaction` is a setting of the `compact_20260112` edit, which performs compaction at a token threshold, and it defaults to `false`. On a message thread (beta, Claude Messages API), the edit is accepted only if this setting is `true` and `instructions` is absent. Every other form gets a 400 error. The accepted form is offered on the Claude API, Claude Platform on AWS, and Claude in Microsoft Foundry.